**Decision guide: CLAUDE.md, skill or hook?**

Anthropic's AI-native SDLC playbook (August 21, 2026) offers several places to put a rule for Claude Code. These questions follow its advice.

*Has Claude made the same mistake twice?* Put the correction in CLAUDE.md, the repo file read at the start of every session. Keep that file under a page, since Claude reads the whole thing and stale lines consume context for nothing.

*Is it institutional knowledge that must be applied consistently?* Write a skill. The playbook presents skills as the way an organization makes such knowledge operational, through instructions that are explicit, version-controlled, applied broadly and updated centrally when policy changes. Components that belong in CLAUDE.md or a prompt should not become skills.

*Must the policy always hold?* A skill alone is not enough, because it is advisory and nothing compels a session to follow it. Back it with a deterministic layer, such as a blocking hook or a review pass at the PR. In the playbook's words, "The skill makes violations rare and the hook makes them close to impossible."

*Is the check quick and tied to one file?* It suits a build-phase hook. Such hooks can block edits to protected paths like generated classes or a frozen package, run the formatter and linter after edits so drift never accumulates, and keep credentials out of the diff. Hooks can end up firing most often during build, where most of Claude's actions are file edits and shell commands, and a hook runs on every action it matches.

*Is the check heavy, like the full test suite?* Run it at the commit or the PR.

*Does it ask a human for approval?* It belongs with the Deploy-stage gates. An approval prompt during the build puts a person back on the critical path of all sessions running in parallel.